**Statement Auditor: an overview**

Statement Auditor is a plugin listed in the Claude marketplace on claude.com. Its stated purpose is to audit pre-generated LP statements before they are distributed. LP stands for limited partner, an investor in a fund, and an LP statement reports on that investor's capital account. The word "pre-generated" fixes the plugin's place in the process: the statements already exist when the audit begins, and they have not yet gone out.

Four components are included in the plugin:

- audit-xls
- nav-tieout
- xlsx-author
- statement-auditor

The last of these shares the plugin's name. The statement-auditor component takes a batch of pre-generated LP capital-account statements and audits them against the fund NAV pack before distribution. NAV is net asset value, and the NAV pack is the fund-level reference with which the statements are compared. In that audit the component ties out three things, namely balances, allocations and fees. To tie out a figure is to confirm that it agrees with its reference. The component flags the discrepancies that it finds, and the marketplace listing says to use it as the final check.

Because the two names match, they are easy to confuse. Statement Auditor, written with capitals and a space, is the whole plugin in the marketplace. The lowercase, hyphenated statement-auditor is the one component, out of four, that performs the batch audit against the NAV pack.